Claude for Excel debugs calculation errors in a workbook: it locates the root cause of an error and suggests fixes. The request can point at a tab, as in "Find the source of the #REF! error in the summary tab," or at a single cell, as in "Trace why cell H15 is returning #DIV/0." The add-in runs inside Excel for Pro, Max, Team, and Enterprise plans. It is not recommended for audit-critical calculations without verification.